**Q: What do I need installed to run the resume-generator demo's docx skill, and what's each piece for?**

The docx skill in the resume-generator demo of the anthropics/claude-agent-sdk-demos repository lists five required dependencies, to be installed if they are not already available. Pandoc handles text extraction, the docx package creates new documents, and LibreOffice performs PDF conversion. Poppler provides `pdftoppm`, which converts PDF pages to images, and defusedxml is used for secure XML parsing. The install commands, in that order:

```bash
sudo apt-get install pandoc
npm install -g docx
sudo apt-get install libreoffice
sudo apt-get install poppler-utils
pip install defusedxml
```